No token-checking code exists anywhere in a property-management dashboard's repository, because WorkOS handles its logins. So when landlords who use a Claude account get rejected over a signing algorithm mismatch, the developer wonders what there is to edit.

The setting is in WorkOS itself. Under Sign in with Claude, a Beta Service that can change during the beta, Anthropic signs the ID token from each sign-in with ES256 by default. To have WorkOS accept that, open the OIDC connection, go to its **Advanced settings**, and set the WorkOS **ID token signing algorithm** to ES256. The WorkOS docs describe it at https://workos.com/docs/integrations/oidc.

The Claude Console has an app setting with the same label. The WorkOS one changes only what WorkOS accepts, while the Claude Console one changes how Anthropic signs the tokens.